**Realistic eval queries for Agent Skills**

An eval query is a realistic user prompt, labeled by whether it should trigger an Agent Skill, used to test the `description` field in the skill's `SKILL.md`. Real users include context that generic test prompts leave out, so good eval queries carry the same kinds of material:

- File paths, such as `~/Downloads/report_final_v2.xlsx`
- Personal context, such as "my manager asked me to..."
- Specific details, including column names, company names and data values
- Casual language, abbreviations and occasional typos